**Pre-launch checklist: a batched Claude moderation request in Python**

Run through these items before scheduling a job that sends several user messages to the Claude API in one prompt and asks which of them violate an unsafe category. The items follow Anthropic's batch moderation example.

**Prompt layout.** Confirm that the five parts appear in this sequence:

1. The opening instruction, "Determine the messages to moderate, based on the unsafe categories outlined below."
2. The user messages, enclosed in `<messages>` tags.
3. The unsafe categories, each on its own line, enclosed in `<categories>` tags.
4. The JSON format that the reply must follow.
5. A list headed "Important Notes" at the end.

**Output wording.** Check for both sentences that ask for bare JSON: "Respond with ONLY a JSON object" ahead of the format, and "Do not include markdown formatting or code fences in your response" among the notes. They matter because the reply text goes straight into `json.loads` with no cleanup step in between.

**Model.** Verify the model ID character by character. The example uses a Haiku model, `claude-haiku-4-5-20251001`, chosen for lower costs.

**Output limit.** Make sure `max_tokens`, the cap on reply length, leaves room for a reply about many messages. It might need to be higher than in single-message moderation, and the batch example sets it to 2048. Anthropic's "All models" table gives the maximum number of output tokens for the model you chose.

The finished request, with `client` as the Claude API client and `assessment_prompt` as the assembled prompt, should match this:

```python
response = client.messages.create(
    model="claude-haiku-4-5-20251001",
    max_tokens=2048,
    messages=[{"role": "user", "content": assessment_prompt}],
)
```